**Zoho Books AR aging and AP**

Zoho Books accounts receivable (AR) aging is built from two lists in the report-builder skill of Anthropic's Small Business plugin. `list_invoices` is filtered to overdue invoices and bucketed on `due_date`, and `list_contacts` gives each customer's `outstanding_receivable_amount`. The filters, in that order, are:

```
status=overdue
filter_by=Invoice.OverDue
```

According to the skill, there is no bill object and there are no vendor payments. Accounts payable (AP) is therefore limited to open commitments: open `list_purchase_orders` plus `list_expenses` with `status=unbilled`.